The **Plugins** page in the Claude apps gives a skill different menu commands depending on where the skill came from. While a skill that you created or uploaded is on, its menu has two commands: **Disable** turns the skill off, and **Delete** deletes it. While a skill that someone shared directly with you is on, its menu shows **Disable** in place of **Remove**. Deleting your own skill also takes it away from anyone you shared it with.